Output artifacts, in the eval report of the `/claude-api hillclimb` workflow, are files that the Claude app generated during a case. Each one is attached to the trace turn that produced it, a trace being the saved conversation for one case and rep:

```json
{"role":"assistant","content":"...","attachments":[{"kind":"html","ref":"v2/out/case_3.html"}]}
```

The full viewer renders the file below that turn. The runner saves the artifact on disk under the variant directory (`v2` in this example) and writes `ref` relative to the flow root.